Planners at an event agency want uploads in a few project conversations to skip screening, so their developer keeps a list of approved conversation IDs and compares each upload against it.

That shortcut rests on a value that proves nothing. With Inference hooks (Claude Enterprise only) and the beta file checks on, the AI security server receives a file frame for each covered upload. Its `session_id` is the conversation identifier that the app sent, or `null` where there is no session. It isn't proof that the conversation exists or belongs to that member, so no rule should be based on it.

The frame has `type` set to `"file"` and a `file` object describing the upload, with no `messages` or `model`. A Python handler should therefore branch first and judge the file itself:

```python
if frame["type"] == "file":
    upload = frame["file"]
```